The Meeting SDK troubleshooting reference is a file in the `meeting-sdk` skill of the Zoom plugin, a partner-built Claude plugin in Anthropic's `knowledge-work-plugins` GitHub repository. Its path is `partner-built/zoom-plugin/skills/meeting-sdk/references/troubleshooting.md`. It lists common Zoom Meeting SDK problems across all platforms, with possible causes and solutions, grouped into failed meeting joins, authentication issues, missing video, missing audio and issues specific to the web.